**Q: We personalize our Claude system prompt with the user's ID and add sections based on feature flags. I assumed the common text would still be cached for everyone. Is it?**

Not the way you hope. Claude API prompt caching matches on the exact prefix, so a session or user ID interpolated into the system prompt, for instance through a Python f-string, creates one prefix per user. Users then can't share cache entries.

Flags fragment the cache similarly:

```python
if flag: system += ...
```

With conditional sections like this one, each combination of flags yields its own distinct prefix. Keep the shared system text the same for all requests, and place the ID and flag-dependent text after the last `cache_control` breakpoint, the marker that ends the cached portion. Delete whatever turns out to be unnecessary.